Mid-conversation system messages give the Claude SDK tool runner (beta) a way to change instructions while its loop is in progress. The technique has two steps: take over the message history, so that your code manages the messages, and append a system message after that turn's tool results. It applies only on models that support mid-conversation system messages and tool changes.